**Q: What changed for model pricing and usage tags in 3P Claude Desktop in January 2027? I'd like a pricing multiplier above 1 and about 30 tags.**

Claude Desktop v20.24353.0 (2027-01-05) made both possible in third-party (3P) deployments. It allowed `inferenceModelPricingMultiplier` to go up to 10, and `usageTags`, which is in beta, to hold up to 64 tags. The same release added rates for 1-hour cache writes and for long prompts to `inferenceModelPricing`.

Both of your plans cross a threshold that needs care. Update all devices before you set a multiplier above 1 or more than 16 tags, because older versions of the app can then block WSL sessions.